The plan produced by the international-expansion skill, from the employment-legal plugin in Anthropic's claude-for-legal repository, closes with a pointer to a follow-up command. After the open items table, it tells the user to run the following to update status as items close:

```
/employment-legal:expansion-update [country]
```

The `[country]` placeholder stands for the country that the expansion plan covers.